Applied to tool definitions in the Claude API, prompt caching lets a developer cache the definitions once and reuse that cached prefix across thousands of later requests. Tool definitions are the schemas that describe each tool to Claude. The approach suits a tool list that is large and stable from one request to the next. Its effect is on price: subsequent requests pay less for those tokens. The definitions still sit in the context window at their full size, so prompt caching frees no room for other content.